**Q: Our product runs on Amazon Bedrock. I assume I can follow the same Claude Platform steps to offer EFS?**

No. Offering Enterprise Frontier Safeguards (EFS) on Amazon Bedrock has its own procedure, described in the guide titled "Offer Enterprise Frontier Safeguards on Amazon Bedrock." The sequence of accepting terms in the Verification Portal, checking access in the Claude Console, connecting a bucket and creating an EFS workspace is the setup for Claude Platform. A Bedrock company should use the Bedrock guide instead of adapting those steps. If you run on a platform other than these two, begin with the EFS availability information.